Deciding how much oversight a tool needs on Claude Managed Agents (beta) comes down to two questions. Could you reverse what the tool does outside the sandbox? Should forwarded end-user text, or wording inside a tool result, be enough to trigger it? If either answer is no, hold each call for approval with `always_ask`. For most other tools, server evaluation through `auto` is recommended, while `always_allow` lets calls through. You record the choice in `permission_policy` (`permissionPolicy` in Java and PHP, `PermissionPolicy` in C# and Go) on each tool.